Noor, a graduate student, is in the queue for a crisis helpline's online chat, and no responder has joined yet. Staring at the screen is making the minutes feel longer, and she wants something useful to do until a person answers.

The digital safety plan from Koko, one of the crisis resources shown in Claude, can be completed digitally while she waits. A safety plan is a short personal guide that helps her spot warning signs and sets out what helps her cope, whom she can reach out to, and how to make her surroundings safer. It takes about five minutes, goes one step at a time, and is free and anonymous with no account needed.

The plan is not a substitute for crisis support. If Noor is in immediate danger, she should contact emergency services.